A bicycle-repair chain has an assistant that turns mechanics' shorthand into readable invoices. It runs on Claude Opus 4.5 through the Claude API. The developer plans to pick the successor by copying whichever model a friend's startup chose.

The friend's choice doesn't settle it, because Anthropic's guidance depends on the developer's own organization. When Anthropic deprecated Claude Opus 4.5 (`claude-opus-4-5-20251101`) on November 23, 2026, it named two replacements and a rule for choosing between them. The default was Claude Opus 5.6, `claude-opus-5-6`. That model has a data retention requirement, and an organization that can't meet it was told to move to Claude Opus 5.5, `claude-opus-5-5`, instead.

So the developer asks one question internally: can the company meet Claude Opus 5.6's data retention requirement? A yes means `claude-opus-5-6`, and a no means `claude-opus-5-5`. Claude Opus 4.5's retirement date on the Claude API is January 22, 2027.